Code execution and file creation is an organization setting on Claude Team and Enterprise plans that affects migrating users. When an organization has it turned off, files Claude created in a person's chats still move from their personal account, but they can't be opened in the organization. Anyone migrating into such an organization should download those files from the personal account first.